# Immersive Mode in the Zoom Apps SDK Layers API

Immersive mode is the part of the Zoom Apps SDK Layers API that builds custom video layouts in place of the standard gallery view. An example guide to it ships with the Zoom plugin in Anthropic's knowledge-work-plugins repository on GitHub, under `partner-built/zoom-plugin`, inside the `zoom-apps-sdk` skill.

Once immersive mode is running, the app has the whole meeting video area. It decides where each participant's video feed appears, it can place background images, and it can lay web content over the scene. The guide names five situations that suit this control: a podcast layout, a talk show, a classroom, a game show and a branded meeting.

An app enters the mode with `runRenderingContext` and leaves it with `closeRenderingContext`:

```javascript
await zoomSdk.runRenderingContext({
  view: 'immersive',
  defaultCutout: 'person'
});

// later
await zoomSdk.closeRenderingContext();
```

A cutout is the shape in which a participant's video is shown. The `person` cutout strips the background by AI segmentation. A comment in the guide's quick start pairs Team with the person cutout and Presentation with the rectangle.

Between those two calls the app composes the screen in layers, each with a `zIndex` that sets its place in the stack. The guide's examples use three levels. The background image, drawn on a 1280x720 canvas, sits at `zIndex: 0`, behind the participants. Participant video goes at `zIndex: 1`. The app's webview overlay takes `zIndex: 2`, on top of everything else.